To see which skills and queues a Zoom Contact Center user has, an app calls two list endpoints, each with its own OAuth permission. The granular scopes reference of the Zoom plugin for Claude (anthropics/knowledge-work-plugins) names `contact_center:read:list_user_skills:admin` for skills and `contact_center:read:list_user_queues:admin` for queues. Giving that user skills requires `contact_center:write:user_skill:admin`, and taking a skill away requires `contact_center:delete:user_skill:admin`.